While reviewing a change request, firewall analyst Owen stops at two entries that he can't explain: a Google storage host and an Anthropic host named "assets-proxy". His team wants a purpose written beside every rule.

Both belong to Import from claude.ai in Claude Desktop on third-party (3P), the feature enabled by `claudeAiImport` with `enabled` set to `true`. The host `storage.googleapis.com` serves the export download. The host `assets-proxy.anthropic.com` serves the scripts of the claude.ai sign-in and approval pages.

Owen can also note when the traffic occurs: import uses its hosts only while a user signs in to claude.ai and fetches an export in the import wizard, and importing a downloaded export file needs none of them. The app's **Egress** list can leave both hosts out, so he allows them even if the exported list lacks them.